Building a deck, a financial model, or a document from start to finish is a multi-step assignment, and on the finance AI platform Rogo such end-to-end workflows are handled by an agent orchestrator called Felix. Rogo does not rely on a single model for this work. Several frontier models are used inside the orchestrator, Claude among them, and Felix is the channel through which Anthropic models are made available.